**`context-1m-2025-08-07` with fallback credit**

The `context-1m-2025-08-07` beta does nothing on Claude models whose context window is 1M tokens. This matters for fallback credit, the Claude Platform beta that lets a refused request be retried on another model without paying to cache the conversation twice. Redemption compares the betas of the refused request and the retry, so for those models the right setup is to leave `context-1m-2025-08-07` off both requests.